**Q: Oncology trial, patients with no other treatment options. How does the anthropics/healthcare FDA Clinical Protocol Template handle treatment duration if we keep dosing after progression?**

Section 6.1.2 (Dosing and Administration) of the template in Anthropic's clinical-trial-protocol skill asks for the starting dose and schedule of the study intervention and control product, including the maximum and minimum duration for participants who continue in the study. It gives your situation as an example: in some oncology trials for participants with no available therapeutic alternatives, intervention continues even after disease progression. In that instance, the template suggests considering alternative designs that let participants roll over to a continued treatment arm, with appropriate instructions included to guide the implementation.